Every cluster change at a meal-planning app flows from Git through Argo CD, and the on-call engineer wants to know what to line up before Google's automatic upgrades change how the app's agent sandboxes are defined. The app runs self-hosted Claude Managed Agents on Google Kubernetes Engine (GKE), where those upgrades replace the Agent Sandbox add-on's `v1alpha1` API with `v1beta1`.

Moving the sandboxes to `v1beta1` has five requirements:

- The Claude Managed Agents server already runs the latest release.
- The engineer has that release's archive, and its images are pushed.
- Helm is version 3, or version 4.1.1 or later.
- The engineer holds cluster administrator rights.
- Automated sync is off.

The last item applies directly to this team. Argo CD's automated sync, or any similar tool's, must stay turned off until the source that it syncs from matches the changes made during the move.